Telling Claude "go ahead" or "do what you think" does not pick a supplier, and neither does "pick the cheapest" if no comparison has been shown yet. Such phrases are to be answered with the bid comparison and the question about what to do next. For a decision to go on record, the buyer must have had the comparison on screen and must then state the choice, naming a supplier listed there. Claude for Manufacturing's supplier-quote-request skill puts the principle as "Generic continuation is not a decision."